For Claude Models on Google Cloud (Anthropic managed), Compliance API setup involves no Compliance Access Key and no Admin API key. The organization reads the Activity Feed, its record of activity events, or calls the Safety Cases API by using the platform's own credentials and the platform's base URL with the workspace left out. Claude Platform on AWS follows the same pattern: its organizations create neither key and rely on that platform's base URL and credentials.